**Remote sessions missing tools or folders**

A bioinformatician uses Claude Desktop's Code sessions on a shared Linux server. After updating, her usual MCP tools are absent and an added folder seems ignored.

Three breaking changes in v3.1623.0 (2026-10-20) are worth checking:

- SSH sessions stopped starting MCP servers from the user's desktop settings on a remote host whose administrator uses Claude Code's `managed-mcp.json` to allow only their own servers.
- On macOS and Linux hosts, an SSH session doesn't start when the host can't report the real location of one of its folders. The fix is a new session from paths with no symbolic links.
- WSL sessions, and SSH sessions on macOS and Linux hosts, stop using an added folder whose saved path is relative, starts with `//`, or starts or ends with a space. This takes effect at the next session start, and the folder stays listed.